**Is there anything official from Anthropic to help me build my own Claude Code plugin?**

Yes. Anthropic's `claude-plugins-official` GitHub repository contains a plugin named plugin-dev, titled the Plugin Development Toolkit, in the `plugins/plugin-dev` folder. It is a toolkit for developing Claude Code plugins, and its guidance covers four areas: hooks, MCP (Model Context Protocol) integration, plugin structure and marketplace publishing. The toolkit delivers that guidance through seven specialized skills, such as hook-development and mcp-integration, and through a guided command, `/plugin-dev:create-plugin`, which walks through creating a plugin from scratch.